**What does `betas` do on `anthropic_beta_vault_credential`, and what if the API rejects a value I put there?**

In the Anthropic Terraform provider, `betas` is an optional list of strings whose values are sent in the `anthropic-beta` header. They are added to `managed-agents-2026-04-01`, which is always sent, and to whatever the provider's own `betas` setting contains. If this list is the only thing you change, the credential is updated in place. Should the API stop accepting one of the values, correct the list and then run:

```
terraform apply -refresh=false
```